**Drug trial or device trial: what changes in the Protocol Foundation step**

Anthropic's clinical-trial-protocol skill for Claude Code, found in the anthropics/healthcare repository, supports drugs through the IND regulatory pathway and medical devices through the IDE pathway. Its Step 2 subskill, "Clinical Protocol Foundation", writes the title page and Sections 1-6, and some of its output depends on the kind of intervention.

| Item | Drug | Device |
|---|---|---|
| Regulatory identifier on the title page | IND number | IDE number |
| Name listed with the protocol number | Product name | Device name |
| Terminology | Drug terminology | Device terminology |

Other rules hold for both. An international trial lists a EudraCT number, and any identifier not yet determined is shown with a [TBD] placeholder. The protocol number follows the sponsor's format when one exists and otherwise takes the form `PROTO-[InterventionAcronym]-[Indication]-001`, accompanied by a protocol/amendment number such as "Protocol No.: 001-00" for a first version.

The intervention type comes from the intervention metadata, which also holds the name, indication and initial context. The Step 1 clinical research summary adds similar trials, FDA guidance, disease background and the recommended design. Sections 1-6 are built from these two inputs, under the structure and regulatory requirements of the selected template.

Device-versus-drug terminology is one of several things Claude is told to absorb after reading the chosen template from start to finish. The others are the NIH structure for Sections 1-6, content depth targets, table formatting guidelines and the quality principles "comprehensive over brief, specific over generic."